**Your own OAuth client** is where an administrator enters a client that you created for Claude. It is one of two ways to register Claude when an MCP server behind an MCP tunnel uses Enterprise Managed Auth, the Claude Team and Enterprise feature that connects users to a connector without OAuth consent. The other way is to have your authorization server accept Claude's Client ID Metadata Document. Dynamic Client Registration isn't supported, so one of these two is needed.